# Troubleshooting: the `Agent` tool is still called during a Claude Code plugin eval

**Symptom.** You test a Claude Code plugin with `claude plugin eval`, the shell command that runs a plugin against cases (a prompt plus pass/fail graders) and scores the results. One case leaves `Agent` out of its `allowed_tools` field, yet a run calls `Agent` anyway.

**Cause.** Leaving `Agent` off the `allowed_tools` list does not take the tool away. It stays available to Claude until you remove it explicitly.

**Fix.** Two mechanisms remove a built-in tool, and they need Claude Code v2.1.299 or later:

- For a single case, put the tool's name in that case's `disallowed_tools` field.
- For all cases in the run, give the tool's exact name to the `--disallow-tools` option.

From the plugin root, this command strips both `Agent` and `TaskStop` from the whole suite:

```bash
claude plugin eval . --disallow-tools Agent TaskStop
```

Keep the target (`.`) ahead of the option. `--disallow-tools` accepts a list, so it would read a target placed after it as another value.

**Confirm.** Look in the output for `Removed from Claude's tools in every case`. Both tool names are listed after that text.

**If the case still scores low.** Check whether you are passing `--json`. That option prints the result document to stdout, or writes it to a path ending in `.json`, and it silences the run: neither progress lines nor the summary table appear. Rerun the case on your own machine without `--json`, and the per-run progress and grader lines print, which shows you why the score came out as it did.